Claude Cowork's doubled usage limits were extended by Anthropic through August 5 to mark the July 7, 2026 launch of Cowork on mobile and web. Cowork is the product where a user hands Claude a task to complete across connected tools, and Anthropic said the extension was meant to leave plenty of room to try bigger tasks.